**Should our rollout checklist fail a Claude Platform MCP tunnel deployment when cloudflared mentions UDP receive buffer sizes?**

No. cloudflared, the part of the tunnel stack that connects outbound to the tunnel edge, may log warnings about UDP receive buffer sizes. Those warnings are a QUIC tuning hint and not an error, so they don't signal a failed deployment. If the tunnel really isn't connecting, keep reading the cloudflared logs and check the common causes: a `TUNNEL_TOKEN` that is missing, expired or copied incorrectly, or a firewall blocking outbound TCP/UDP on port 7844 to the tunnel edge. MCP tunnels on Claude Platform are in research preview.